**Closing a study and waiting for a recap**

A chess-training site has an agent annotate a player's past games in the background. When the player clicks "close study," the backend archives the session and then waits for the agent to write a recap of what was annotated. The recap never arrives.

Archiving a Claude Managed Agents (beta) session ends its workflow runs, which are executions of programs the agent wrote to run many agents. Running and idle runs both end, and `workflow_run.status_ended` carries this `result`:

```json
{"type": "stopped"}
```

After an archive or termination, the agent gets no turn to read how the run ended, so the backend should stop waiting for a recap.

A run that the agent stopped gets the same result, and the event doesn't say which happened. The site also shouldn't treat those two as the only causes of `stopped`.